A programming Q&A bot inside a coding bootcamp's forum runs on Claude Sonnet 4.6. Instructors notice that it seems sure-footed on libraries released in spring 2025 but patchy on ones from that December, even though a spec sheet mentions January 2026.

Claude Sonnet 4.6 has two separate dates. Its training data cutoff is January 2026. Its reliable knowledge cutoff, the date through which its knowledge is most extensive and reliable, is August 2025. December 2025 falls between them, so instructors should treat August 2025 as the line to trust.

If later knowledge matters for the course, every model in the current lineup has a more recent reliable cutoff. Claude Opus 5.6 and Claude Sonnet 5.6 reach October 2026, while Claude Fable 5.2 and Claude Haiku 5.5 reach June 2026. Claude Sonnet 5.6 is the suggested migration target from Sonnet 4.6.